**Choosing between turning Claude off, a reset, and a removal**

The goal decides which Claude Tag operation to use on a Slack channel. If Claude should stay out of the channel, a settings change that turns Claude off is the right step. If the settings should be wiped but the sessions and memory kept, the operation is a channel reset. When the channel is being retired, or nobody needs its sessions or memory anymore, the operation is channel removal, which Claude Enterprise organizations can run with the Claude Tag API (beta).